Read-only, in the Claude Tag API, can follow from a Bundle credential's state as well as from its configuration. A credential that's waiting for approval, or that isn't enabled in claude.ai, is one that Claude can't use, and the API treats it as read-only. Its type makes no difference: a `basic` credential in that state is affected even though `basic` is among the four types that the API can add. Updates and deletes return `400` with `credential_read_only`. The API is a beta for Claude Enterprise organizations only.